**Using one Claude detection on several copies of an image**

*We send Claude one version of a form, but we also keep a much sharper scan of it. Do I have to ask again with the big scan to get positions there?*

No second request is needed for the mapping. Convert Claude's pixel coordinates to relative coordinates, values from 0 to 1, by dividing by the width and height of the resized image Claude processed. Those values multiply against whichever surface you act on: the original image, a full-resolution scan, or a screen.

A relative point of (0.5, 0.5), for example, becomes (537.5, 760.0) on a 1075x1520 original. For the sharper scan, multiply by its own width and height. On a screen where screenshot pixels differ from logical coordinates, also divide by the display scale factor.